**Q: Our GitHub branch protection already requires a set number of approvals. That keeps a human in charge once Claude is reviewing PRs, right?**

No, a plain count of required approvals isn't enough, because GitHub can count a bot's approving review toward it. With Claude reviewing pull requests, separation of duties holds only if branch protection requires a person's approval. Set it up this way:

- Require review from code owners.
- Give every path an owner, and make sure those owners are people.
- Dismiss approvals when new commits are pushed.
- Turn off bypass.
- Keep code owners' credentials away from agents.

Once those controls are in place, approval comes from a human who is informed by Claude's findings.